**I need to re-run the Enterprise Frontier Safeguards bucket Terraform. What can I safely change the second time around?**

Very little. A repeat apply of the Enterprise Frontier Safeguards (EFS) setup file has to use the region and values of the first one. You may change `review_expiry_days`, and you may change `transcripts_expiry_days` only when Anthropic has given you another number.

The names of the IAM roles that Anthropic uses include 20 characters derived from `organization_id`, `user_profile_id` and `bucket_name`. Should either id change, the apply stops and explains why. Don't force past that stop. Forcing replaces the roles, and once the Claude Console's "Test setup" has passed, Anthropic can then no longer reach your bucket.